**Q: What does `--admin` do on `ant auth login`? Does it swap my normal permissions for admin ones?**

It adds to them. An `ant` CLI sign-in already requests a set of scopes, and the `--admin` flag puts `org:admin` on top of that set:

```bash
ant auth login --profile admin --admin
```

What changes is the reach of the sign-in. A usual one works in a single workspace, while an admin sign-in can make changes across your whole Claude Console organization. You need the admin role to sign in with this scope.

The command above stores the sign-in under a separate profile named `admin`. It also makes that profile the CLI's active one, in your other shells too, until you switch back.